# "I updated the agent, so why do new sessions still use the old model?"

In Claude Managed Agents (beta), a model change normally applies to the next session you create. When it doesn't, work through the places below. On Amazon Bedrock, some of these details differ.

## Confirm the update itself

In the Python SDK, the update takes the retrieved agent's ID and `version`, along with a `model` object. Printing the result shows what the agent now holds:

```python
updated_agent = client.beta.agents.update(
    agent.id,
    version=agent.version,
    model={
        "id": "claude-opus-5-6",
        "effort": "medium",
        "inference_geo": "us",
    },
)

print(updated_agent.model)
```

The effort level and the inference geo pin (where inference runs) should reflect your own choices.

## Look at how the session starts

- **With a pinned version.** A pin continues to select the old agent version until you change it.
- **From a scheduled deployment.** The deployment holds on to the old version until you move it.
- **Through an agent that lists this one.** The list still references the old version.
- **With a model override.** Code that overrides the model at session creation needs the new model, together with its settings, written into the override.

## Follow the chain upward

Suppose agent A lists agent B, and B was moved to `claude-opus-5-6`. Updating A's list to reference B's new version creates a new version of A, so whatever pins, schedules or lists A must be moved next.

A stale list becomes a hard failure after a retirement. If the version of B that A references uses a retired model, creating a session with A returns a 400 error. Update B first, then update A so that its list references B's new version.